Anthropic's worked example for Claude Managed Agents prices a 1-hour coding session on Claude Opus 5.6, whose rates are $4 per million input tokens and $20 per million output tokens:

```text
Input    50,000 × $4 / 1,000,000   = $0.20
Output   15,000 × $20 / 1,000,000  = $0.30
Runtime  1.0 hour × $0.08          = $0.08
Total                              = $0.58 USD
```

Output is the largest item even though it has fewer tokens than input, and session runtime is the smallest.